Two Claude clients live in a library's catalog system: one answers patrons' questions, and the other tags thousands of old records overnight. The tagging job floods the dashboard with trace records that nobody reads, and the developer has been filtering them out by hand.

OpenTelemetry spans, the trace records that the Anthropic SDK emits, are on by default, but they can be switched off for a single client. In Python:

```python
client = Anthropic()
quiet_client = Anthropic(open_telemetry=False)
```

The overnight job uses `quiet_client`, and patron requests stay traced. The same switch helps when another library already traces the SDK.

Elsewhere the option is `openTelemetry` (TypeScript, Java, PHP), `OpenTelemetry` (C#), `option.WithoutOpenTelemetry()` (Go) or `.open_telemetry(false)` (Rust). The environment variable `ANTHROPIC_OPEN_TELEMETRY=false` also turns spans off.